**Claude Models on Google Cloud (Anthropic managed)**

Claude Models on Google Cloud (Anthropic managed) is the Claude API, operated by Anthropic and reached through a customer's own Google Cloud project. It works with Google Cloud credentials, IAM, and Marketplace billing. Claude Code connects to it once the user has signed in to Google Cloud and set three environment variables. The **Code** tab of the Claude Desktop app can use it as well, but that path has its own Claude Desktop setup guide rather than the Claude Code steps.